Stage 3 of the Claude Security plugin's attack-surface-analysis pipeline receives enforcement points in its handoff, namely the recorded authentication boundary and state guards. A future stage-1 run gains candidates for gating: unintended-early paths (code running ahead of a boundary with no functional need to do so) that are both reachable in the default configuration and unused by default functionality. Both outputs come from stage 2, the Early Reachability Audit, and this is how the stages compose.